**Telling the model something new without losing its reasoning**

When the working directory changes mid-conversation, re-rendering the system prompt would invalidate later `thinking` blocks on a preserved-thinking model such as Claude Fable 5.2. A new message at the end of the Claude API transcript conveys the same fact safely:

```
Primary working directory: /repo/worktrees/x (was /repo)
```

The transcript stays authoritative, its head stays untouched, and new information arrives at its tail. An edit that happened by accident is deleted from the harness. An intentional one, like this update, is recast in what is called its append-only form.